The Claude in Chrome connector is set up in the Claude Desktop app's settings. Click your initials in the lower left corner and select "Settings." Find Claude in Chrome in the list and click "Configure." Toggle the connector on, then download and install the browser extension if you haven't already. Claude in Chrome now appears in the "Connectors" drop-down on your chats with Claude. It is disabled there by default, so you need to enable it manually for each conversation.